# Comparing the Price Tools in the LSEG Plugin's `/analyze-fx-carry` Workflow

The `/analyze-fx-carry` command of the LSEG Financial Analytics Plugin (partner-built, in the anthropics/financial-services GitHub repository) runs seven steps. The first gathers input and the last synthesizes the report. The five steps between them call `fx_spot_price`, `fx_forward_price`, `fx_forward_curve`, `fx_vol_surface` and `tscc_historical_pricing_summaries`, in that order. Four of these tools deal with prices and carry, and they differ in what they receive and what Claude does with the result.

| Step | Tool | Called with | Claude's task |
|---|---|---|---|
| 2 | `fx_spot_price` | The currency pair | Extract mid, bid and ask rates and the bid-ask spread |
| 3 | `fx_forward_price` | The pair and target tenor | Extract forward rate and forward points; compute annualized carry |
| 4 | `fx_forward_curve` | The pair (list, then calculate) | Present forward points, annualized carry and cumulative carry by tenor |
| 6 | `tscc_historical_pricing_summaries` | The pair's RIC, its instrument code | Assess 52-week range, position in range and trend direction |

The two forward tools differ in breadth. A tenor is the horizon of a forward, and `fx_forward_price` prices a single one, the user's target. By contrast, `fx_forward_curve` covers tenors from ON (overnight) through 1Y, and Claude is told to identify the sweet-spot tenor among them.

The history tool looks backward rather than forward, and the command specifies both of its settings:

```
interval: "P1D"
tenor: "1Y"
```

Step five, `fx_vol_surface`, sits between the curve and the history call and assesses volatility risk.